Tenants type whatever they like into a maintenance-request form, and a building-management agent on Claude Managed Agents forwards that text to a contractor-dispatch API. The dispatch key travels in an `Authorization` header. Its owner wants the real key to appear in as few places as possible.

The key is a vaulted `environment_variable` credential: the sandbox holds a placeholder, which is replaced with the secret at egress. The optional `injection_location` field chooses where in the request this replacement happens. Create the credential with:

```json
"injection_location": { "header": true }
```

On create, the omitted `body` field defaults to `false`. Most services read an API key from a request header, so header-only is the narrower configuration. Bodies are the broader exposure surface, because they are often assembled from content the agent is working with, like these tenant messages. A placeholder that lands in the body is then sent literally, unsubstituted.